At the end of an expensive month, a high school teacher suspects that restaurants and forgotten subscriptions ate her paycheck. She would rather ask a plain question than scroll through a list of charges. Her finances are tracked in Copilot Money, a personal finance app, and Copilot Money offers a connector for Claude. Once it is connected, she can ask questions in Claude and get answers pulled from her own Copilot Money data. Copilot Money gives four examples of such questions: how much she spent on dining last month, which subscriptions renewed this week, how she is tracking against her budget, and how her net worth is trending. The condition is the connection itself, which she sets up with "Add to Claude" on the Copilot Money listing in the Claude marketplace.